**Project log: from a weekly fast mode figure to finer detail**

*Monday.* Started with the question of how much fast mode each model uses in our Claude Console organization. The legacy Usage and Cost API exposes this as the `speed` dimension of its usage report, intended for monitoring standard versus fast mode. First request, sent with our Admin API key:

```bash
curl "https://api.anthropic.com/v1/organizations/usage_report/messages?\
starting_at=2026-02-01T00:00:00Z&\
ending_at=2026-02-08T00:00:00Z&\
speeds[]=fast&\
group_by[]=model&\
bucket_width=1d" \
  -H "anthropic-version: 2026-10-21" \
  -H "x-api-key: $ANTHROPIC_ADMIN_KEY"
```

A bucket is one aggregation interval, here a day. Seven days makes 7 buckets, which is the default limit at `1d`.

*Tuesday.* The team asked for a full month. Daily granularity tops out at 31 buckets, so a calendar month is within the maximum, though above the default of 7. Added pagination handling: when `has_more` is `true`, the `next_page` value goes into the following request as `page`.

*Wednesday.* Someone wanted hourly detail. With `bucket_width=1h` the default is 24 buckets and the maximum is 168. One week sits at the maximum, and a month of hours exceeds it.

*Thursday.* Looked at a short burst minute by minute. For `bucket_width=1m` the default is 60 buckets and the maximum is 1,440, which covers one day.

*Friday.* Wrote the pairs into the README as default/maximum: 7/31 daily, 24/168 hourly, 60/1,440 per minute. Also noted that this API is legacy and that any new integration should go to the Usage and Cost Analytics API, currently in beta.